Pydantic Logfire is a partner destination for Claude OpenTelemetry traces that provides production-grade AI and general observability. PostHog is another partner, described as an all-in-one platform for building successful products. The OpenTelemetry Protocol (OTLP) delivers traces to both. Traces come from the Claude API and the Anthropic SDK, and each one is the full record of a request, divided into steps called spans.